**Briefing: the Lightbringer plugin for Claude**

*What it is.* Lightbringer is a plugin listed in the Claude marketplace that brings patent and invention management into Claude. A user connects their Lightbringer organisation and then works with its intellectual property (IP) directly in the conversation. The listing summarises the scope as being able to "search your portfolio, draft, validate and submit inventions, and collaborate on patent reviews without leaving the chat."

*What it can read.* Once the connection is in place, the organisation's portfolio is open to searching and reading from Claude. The listing names four kinds of material in that portfolio: inventions, patent applications, strategies, and reports.

*How it fits with other tools.* The listing points out that Claude can use all of a user's connected tools in one conversation. For that reason, according to the listing, Claude can pull in engineering work that has already been done, namely code, design docs, tickets, and chat, and help the user capture the inventive parts straight into Lightbringer.

*How access is limited.* The plugin's reach is scoped to the Lightbringer organisation that the user has authenticated with, and that scoping works via OAuth, an authorisation protocol. Consent is split in two: reading and writing each have their own consent rather than sharing a single grant.